**Question:** One of our customers runs their own bucket for Enterprise Frontier Safeguards and asked us to respond to a Safety Case for them. Can we, and if not, are we out of the loop entirely?

**Answer:** You can't respond to it. When a customer holds their own Enterprise Frontier Safeguards (EFS) bucket, that customer reviews their own Safety Cases, and your platform has no way to respond to those cases.

You aren't out of the loop, though. Your platform remains its customers' contact for Safety Cases, including customers who hold their own bucket. Be careful about pointing them to the EFS FAQ for answers: it doesn't cover a company that gets EFS through a platform like yours.